# Briefing: Claude Haiku 5.5's results on Claude Managed Agents tasks

**Headline.** On an Anthropic-internal set of 79 scripted agent tasks run as Claude Managed Agents sessions, Claude Haiku 5.5 at `medium` effort passed 91% to 93% of attempts in three runs on October 8 and 9, 2026. Claude Haiku 4.5 passed 63% in a run on October 8. The tasks span eight areas, among them memory, multiagent and long-context work, with five attempts per task per model.

**How far to trust the gap.** An attempt passed only when the grader, Claude Sonnet 4.6, marked every checklist line as met, so the rates depend on that grader. The comparison is also of each model as served, not at matched settings. No thinking setting was sent, so Claude Managed Agents applied its own per-model thinking settings: Claude Haiku 5.5 thought on 59% of requests, against 22% for Claude Haiku 4.5.

**Short prompts.** The two models treat small requests differently. Claude Haiku 5.5 can cache a prompt from 512 tokens upward; Claude Haiku 4.5 requires 4,096. The older model left 80% of its requests uncached, every one with a prompt of roughly 4,100 tokens or less.

**Long prompts.** Most of Claude Haiku 5.5's cost sat in its longest prompts. Any request with a prompt above 100,000 tokens is charged higher long context prices, decided request by request from that prompt's length. In the October 7, 2026 run, 87 requests fell in this band. They were about 5% of traffic and 73% of cost, and eight long-context tasks held three quarters of the spend.

**For planning.** A team weighing the switch should count how many of its own prompts fall under 4,096 tokens and how many exceed 100,000.